Imagine the requirement is a Claude Managed Agents (beta) session with async tools on and twenty-five dollars budgeted. The dollar figure must be converted to cents, and it has to be present in the creation request, because an existing session can't have a budget attached later. In the Anthropic C# SDK, with `agent` and `environment` already created, both settings go into `client.Beta.Sessions.Create`:

```csharp
using Anthropic.Models.Beta.Sessions;

var session = await client.Beta.Sessions.Create(new()
{
    Agent = agent.ID,
    EnvironmentID = environment.ID,
    AsyncTools = new BetaManagedAgentsSessionAsyncToolsEnabledParams(),
    // 2500 cents = $25.00
    Budget = new() { MaxListCost = new() { Amount = "2500", Currency = "USD" } },
});
```